To answer a reviewer, a postdoc needs to rerun an analysis built on scvi-tools packages from early 2024. She recreates the environment, numpy 2.0 ends up installed in it, and code that used to run now breaks. She wants to keep the older builds so that the rerun stays close to the original.

The bio-research plugin, part of the GitHub repository anthropics/knowledge-work-plugins, covers this in the known compatibility issues of its scvi-tools environment setup reference. It lists numpy 2.0 issues as affecting early 2024 builds. The fix it gives is to install a numpy version below 2.0:

```bash
pip install numpy<2.0
```

The entry is limited to early 2024 builds, which is what the postdoc's recreated environment contains.